**Which values count as a green light for the ZDR workspace?**

*Q:* I expected a few statuses to mean "approved enough." For an end customer who applied to Anthropic for zero data retention (ZDR), which ones let me reroute them?

*A:* Just `active`, found at `programs.efs.features.data_retention_exemption.status` in the Claude API user profile:

```json
{
  "programs": {
    "efs": {
      "features": {
        "data_retention_exemption": {
          "status": "active"
        }
      }
    }
  }
}
```

With that value, the customer's requests can go through your workspace with ZDR. One limit applies: if the customer serves Claude to their own customers, only their internal use moves. Any other value, or no status at all, means all of their requests stay in the workspace with 30-day retention.